**The Drive option is greyed out in my Claude project. How do I get a Google Doc into the project's files?**

Google Drive files can be added only to a private Claude project. In a project that isn't private, the **Drive** option is dimmed and shows **Only accessible from private projects**, so check whether yours is private.

In a private project, with the Google Drive connector connected, do this:

1. Open the project and, in the **Files** or **Context** section, select **Add** or the **+** button, whichever you see.
2. Select **Drive**.
3. Search for the file, paste its Google Drive URL, or select it from the list.

The file then appears in the project's knowledge.